# How to build a custom drag with the Claude beta browser toolset

The browser toolset of the Claude beta Messages API has low-level pointer actions that split a drag into separate steps. They work with viewport coordinates. A `BetaBrowserCoordinateTarget` names a point in viewport pixels, with `x` counted from the left edge and `y` from the top edge, in the same frame as a full-viewport screenshot.

**Step 1: press.** The `left_mouse_down` action presses the left mouse button at a viewport coordinate and keeps it held. Its input has a `target`, which is a `BetaBrowserCoordinateTarget`, and an optional `tab_id`. With example values, a call looks like this:

```json
{
  "type": "tool_use",
  "id": "call_1",
  "name": "left_mouse_down",
  "toolset_name": "browser",
  "input": {
    "target": { "type": "coordinate", "x": 120, "y": 340 }
  }
}
```

**Step 2: release.** The `left_mouse_up` action, whose input type is `BetaBrowserLeftMouseUpInput`, lets go of the left button at a viewport coordinate. Pairing it with `left_mouse_down` is what performs the custom drag.

**Positioning without a click.** A third action, `mouse_move` (input type `BetaBrowserMouseMoveInput`), moves the pointer to a viewport coordinate and does not click.

**Reading the calls.** All three actions arrive in the shape shown above. Each is a block with `type: "tool_use"`, an `id` string, a `name` that identifies the action, `toolset_name: "browser"` and an `input` whose fields depend on the action. A block may also carry `caller`, a `BetaToolUseCaller` that says which party invoked the call: the model directly, or a server tool on its behalf. The block above has no `caller` because the field is optional.